Amara leads a mobile team that merges many pull requests. Her local list of branches keeps filling with finished work, and she wants to know how often to clear it out.

The Commit Commands Plugin README gives a cadence in its tips: run `/clean_gone` weekly to maintain a clean branch list. Amara picks Friday afternoons and types this in Claude Code:

```bash
/clean_gone
```

The command finds local branches marked [gone], meaning that they have been deleted from the remote repository. It removes any worktrees associated with them, deletes the branches and reports what was cleaned up. If no cleanup was needed, it says so.

The README describes the command as safe to run because it only removes branches already deleted remotely, and it calls it especially useful after merging multiple pull requests, which is the usual state of Amara's repository by the end of a week.